A developer at a board-game rules assistant wrote a reusable Terraform module that only looks up Claude objects through data sources. As soon as a colleague's project included it, `terraform init` failed while searching for `hashicorp/anthropic`, a name that appears nowhere in the code.

The new module never said where the provider comes from. Any module using the Anthropic Terraform provider's resources or data sources must name the provider in its own `required_providers` block, and when it doesn't, Terraform looks for `hashicorp/anthropic`. The fix is this line in the module's entry for the provider:

```hcl
source = "anthropics/anthropic"
```

The requirement holds per module, so the developer checks each one that touches the provider's resources or data sources, then runs `terraform init` again.